`.http_response`, `.headers` and `.url` on raw and streaming responses are `httpx2` types in the `anthropic` Python SDK 1.x. `httpx2` is the maintained, API-compatible fork of `httpx`, and these objects carry attributes identical to the old ones. The same type change applies to `APIStatusError.response`, `APIConnectionError.request`, the `request` and `response` arguments that `http_client` event hooks receive, and `cast_to=httpx.Response` on the low-level `client.get`, `client.post` and sibling methods.

```python
raw = client.messages.with_raw_response.create(...)
raw.http_response  # an httpx2.Response
```